**The first releases of the Anthropic TypeScript Vertex SDK**

The Anthropic TypeScript Vertex SDK began with version 0.1.0 on 2024-01-23, which added support for Google Vertex. Version 0.2.0 followed on 2024-02-13 and made messages generally available, a change marked as breaking. Version 0.3.0, released on 2024-03-19, noted that the Vertex API was no longer in private beta.